**Debugging checklist: 400 from an older model that supports prefilling**

A request to a Claude 4.5 or earlier model that isn't retired comes back with status 400, and its last message has the `assistant` role. Read the error's `message` first, since the Claude API explains the cause there. Then inspect the end of that last message: `"Answer: "` fails because of its final space. Also look for `output_config.format`, because structured outputs trigger the same status in such a request. Both are limits on a prefill, the name for that closing `assistant` text.